**Q: I have one specific rule change and a pile of internal policies. How do I see which policies it hits?**

Run `/policy-diff`, a skill in the Regulatory Legal plugin for Claude Cowork. It diffs a specific regulatory change against your indexed policy library. The skill is already structured to read the new rule against your current policies and pull out two things: which policies the rule touches, and where the gaps are.

The comparison runs against the indexed library, and the same plugin's `/cold-start-interview` skill is what indexes it. If plugins are managed by your admin and Regulatory Legal isn't available yet, a plain prompt asking Claude to read the regulation against your policies works without the plugin.